Hana administers Claude Code access at a university lab where people often belong to several groups. She has been hand-writing a combined policy for each overlap, because a researcher in two groups receives only one group's rules.

That is the Claude apps gateway's default mode, `first_match`: the first matching policy is applied on top of the `match: {}` catch-all, which matches every authenticated user. Layered mode applies every policy that matches a user, down to the first `match: {}` policy. Hana sets `policy_mode: layered` in the `managed` block of `gateway.yaml`, beside `policies`:

```yaml
managed:
  policy_mode: layered
  policies:
    - match: { groups: [no-web] }
      cli:
        permissions: { deny: ["WebFetch"] }
    - match: {}
      cli:
        availableModels: [sonnet]
        enforceAvailableModels: true
```

Every gateway replica must run Claude Code v2.1.316 or later. Hana should review her overlaps first, since layered policies can combine into looser rules than any one gives alone.